**Writing file paths in a Claude Code plugin**

Two kinds of path appear in a Claude Code plugin, and each has its own form. If validation with `claude plugin validate` reports a component path, check whether it lacks the leading `./`, because paths without that prefix are reported. When a hook command or an MCP server config needs to point at one of the plugin's files, the form is different: write the reference as `${CLAUDE_PLUGIN_ROOT}/...`, with the file's path following the prefix.